A developer building a chess-coaching app wants Claude to reason through a position before recommending a move. Her current trick is a system prompt that begs the model to "think carefully first." The Claude Messages API has a feature for this: extended thinking, where the model reasons before it answers. On Fable / Mythos 5, 5.1 and 5.2, on Opus 4.6 and later, and on Sonnet 4.6 and later, the recommended form is adaptive thinking, requested with `"type": "adaptive"` in the `thinking` object. It takes no token budget. Her app calls `claude-opus-5-6`, which belongs to the Opus 4.6-and-later group, so her raw HTTP request body looks like this:

```json
{
  "model": "claude-opus-5-6",
  "max_tokens": 16000,
  "thinking": {"type": "adaptive"},
  "messages": [{"role": "user", "content": "White to move: which plan is strongest here?"}]
}
```